Kwame maintains the automation that pushes Claude Code rules to teams at a energy utility. His logs say only "request failed", and he wants each failure recorded with its exact cause.

The endpoint `POST /v1/organizations/claude_code/managed_settings/rbac_groups/{rbac_group_id}`, which sets an RBAC Group's Claude Code managed settings, puts a code in `error.details.error_code` of the response body. His handler can branch on these values:

- HTTP 400: `cmek_feature_unsupported`, `cmek_key_disabled`, `request_body_timeout`, `settings_document_limit_exceeded`, `settings_history_limit_exceeded` and `rbac_group_order_limit_exceeded`
- HTTP 403: `sandbox_egress_restricted`
- HTTP 404: `rbac_group_not_found`

He also needs a fallback branch, since the call can return the general HTTP errors as well. The Claude Code Managed Settings API is in beta, available only to Claude Enterprise organizations, and requires the header `anthropic-beta: ce-claude-code-managed-settings-2026-10-06`.